The Claude API, Claude Models on Google Cloud (Anthropic managed), and Claude Platform on AWS are the platforms where preserved thinking is listed for two APIs: the Messages API and Managed Agents. Preserved thinking determines whether a supported Claude model can use thinking blocks from earlier turns. The first two platforms cover nine models in both APIs, and Claude Platform on AWS covers seven, without Claude Mythos 5.2 or Claude Mythos 5.1. All other listed platforms show it for the Messages API only.